# Worked example: pricing a Claude API prompt before sending it

A developer using the Python SDK wants to know what the input of a long request will cost on `claude-opus-5-6`. The calculation has two steps: count the tokens, then multiply by the price of one token.

**Step 1: count.** `client.messages.count_tokens()` takes the model, the messages and the system prompt, and its response carries the total in `input_tokens`.

**Step 2: convert the price.** Input on `claude-opus-5-6` costs $4 per 1M tokens, which is $0.000004 per token.

```python
import anthropic

client = anthropic.Anthropic()

def print_estimate(messages, system):
    count_response = client.messages.count_tokens(
        model="claude-opus-5-6",
        messages=messages,
        system=system,
    )
    estimated_input_cost = count_response.input_tokens * 0.000004  # $4/1M tokens
    print(f"Estimated input cost: ${estimated_input_cost:.4f}")
```

Suppose `input_tokens` comes back as 25,000. The product is 25,000 × 0.000004 = $0.10, and the function prints `Estimated input cost: $0.1000`.

The multiplier belongs to one model. For `claude-sonnet-5-6`, the choice for high-volume production work, input is $2.00 per 1M tokens, so the developer would count with that model ID and multiply by 0.000002. Output is priced separately, at $10.00 per 1M tokens on Sonnet 5.6 and $20.00 on Opus 5.6, and this estimate leaves it out.

Prompt caching, which discounts repeated context, also changes the picture. The formula charges every token at the full input rate. A first request gets no caching discount, but subsequent ones pay far less for the cached part, at a cache-read price that varies from model to model.